**`api.anthropic.com` and `claude.ai` in an Enterprise Admin Console deployment**

`api.anthropic.com` is the host that Claude Desktop contacts at every launch when it is managed through the Enterprise Admin Console. The launch request checks the user's sign-in and downloads the configuration that administrators saved. While running, the app contacts that host again every 10 minutes by default to look for configuration changes. `claude.ai` is contacted when the user signs in, and the sign-in pages also load scripts and browser checks from other required hosts.